To learn when Anthropic expects an answer to one of its messages in the Safety Cases API (beta, Compliance API), read `respond_by`; a `null` there means no deadline. The related Safety Cases are in `case_ids`, the text is in `message`, and the category is in `kind`. The record also includes `created_at`, `organization_id`, and an `id` like `rvn_01Jt5Yw2MnQx8VbK4zRcHd6F`. This is the Safety Notice object, with `type` set to `compliance_review_notice`. Its file form, the Safety Notice file, adds `schema_version` and drops both `type` and `organization_id`.